**`IncompleteResult` in SEP-2575**

`IncompleteResult` is the response that carries a Model Context Protocol (MCP) server's input requests to the client under SEP-2575 (created 2025-06-18). Server-to-client interactions, namely sampling, elicitation and listRoots, are embedded in it rather than sent as independent requests. It is returned from specific request paths such as `CallTool`, `GetPrompt` and `ListResources`. On receiving one, the client satisfies the input requests and then retries the original request. SEP-2575 is preserved as a historical record, and the current MCP specification sets the authoritative requirements.